The finance lead at a Web3 startup faces token movements scattered across several chains and exchange accounts. He wants them valued in the company's own currency and entered in its accounting system. According to its Claude marketplace listing, the crypto accounting software Breezing covers that path in four steps.

First, it imports transactions from more than 70 blockchains and exchanges. Second, it prices them in the user's base currency. Third, it computes cost basis and net gain or loss. Fourth, it books journals to an accounting platform, and the listing names three: Xero, QuickBooks Online and Bexio. If his company keeps its ledger in one of those, the journals can land there. With the Breezing connector added, Claude can start the net gain or loss calculation and trigger the sync to that platform.